**Input parameters of `read_page`**

`read_page` is the browser toolset tool in the Claude Platform's beta Messages API that returns a page's accessibility tree. Its input, `BetaBrowserReadPageInput`, has four parameters: `depth`, `filter`, `ref` and `tab_id`. All four are optional, and each may also be null. `depth` is a number, `filter` is a `BetaBrowserReadPageFilter`, and both `ref` and `tab_id` are strings.

```json
{ "depth": 10, "filter": "interactive", "ref": "ref_7", "tab_id": null }
```